The CLAUDE.md Management plugin, named claude-md-management in Anthropic's claude-plugins-official repository on GitHub, ships a skill called claude-md-improver that audits CLAUDE.md project-memory files against the current state of a codebase. Among the skill's reference files is update-guidelines.md, titled "CLAUDE.md Update Guidelines." That file covers four topics: which information belongs in a CLAUDE.md file, which information should stay out, the format for presenting a proposed change, and a checklist for validating an update before it is finalized.